Kenji, a robotics researcher, normally starts a remote machine with a shell one-liner that pipes his lab tool's output through a filter and uses an environment variable. He wants Claude Desktop to run it and connect to the result.

`sshHostCommands` fits the goal, but the one-liner won't work as written. Desktop doesn't read `command` as shell syntax, so pipes and variables don't work. Kenji has to write it as a program followed by its arguments.

The setting is an array of objects. Each requires `id`, `name` and `command`, and may add `sshIdentityFile` and `startDirectory`. Here `acme-dev create` stands for his own tool:

```json
{
  "sshHostCommands": [
    {
      "id": "devbox",
      "name": "Dev box",
      "command": "acme-dev create"
    }
  ]
}
```

It goes in user or managed settings and needs Claude Desktop v3.6556.0 or later on macOS or Linux, or v4.16336.0 or later on Windows (with the program's full path), signed in with a Claude account.